`enabledPlugins` in a repository's project settings can turn on a Claude Code plugin that you'd prefer not to use. To opt out, set that plugin to `false` in `.claude/settings.local.json`. A `false` in user settings doesn't work, because project settings take precedence over it. A plugin enabled by managed settings is a different case and stays on.

```json
{
  "enabledPlugins": {
    "code-formatter@team-tools": false
  }
}
```